Details about an end customer, such as entity type, country, a reference ID, onboarding time, account status and an email hash, can be sent when a developer creates a Claude Platform user profile with `POST /v1/user_profiles`. They go in the `external_user_details` object, while a value like the customer's plan goes in `metadata`. Both objects are optional. In the example below, `<hash>` stands for the hash value.

```json
{
  "metadata": {"plan": "pro"},
  "external_user_details": {
    "entity_type": "individual",
    "country": "ES",
    "reference_id": "user-4821",
    "onboarded_at": "2026-03-15T10:00:00Z",
    "account_status": "active",
    "email_hash": "<hash>"
  }
}
```